**Q: A colleague told me that when Claude Code builds an artifact, it avoids brand-new library releases and fixes each library at one version. Is that right?**

Your colleague is right, as of Claude Code 2.1.293. That release improved artifacts so that Claude pins libraries to exact versions two weeks old or older. The rule has two parts. A pinned library is tied to one exact version, not to a range. The chosen version must also be at least two weeks old, so a version released a few days earlier does not meet the rule. The changelog lists the change as an improvement to artifacts without giving a reason for the two-week threshold.